**Multiple `tool_use` blocks: what a second tool changes in a Claude API loop**

Multiple `tool_use` blocks in one Messages API response are separate requests, each asking your code to run a tool. Once a Python agent on `claude-opus-5-6` has a second tool, such as `list_calendar_events` beside `create_calendar_event`, Claude might make several independent calls at once and return them together. The loop therefore has to visit every `tool_use` block in `response.content`. Taking only the first one is insufficient.

```python
for block in response.content:
    if block.type == "tool_use":
        result = run_tool(block.name, block.input)
```

`run_tool` is your own function that executes the named tool.